The union type limit for structured outputs on Claude Mythos Preview and models at version 5.5 or lower is 16 parameters per request, counted across all strict schemas. A parameter has a union type when it uses `anyOf` or a type array like this one:

```json
{ "type": ["string", "null"] }
```

Parameters written this way are especially expensive, since they make compilation cost grow exponentially.